# Glossary: terms that matter for Enterprise Frontier Safeguards on Amazon Bedrock

These entries cover Enterprise Frontier Safeguards (EFS) as it works on Amazon Bedrock, where it is in beta.

**AWS-managed storage.** The place where Bedrock keeps copies of your prompts and responses for as long as you haven't connected a bucket of your own. This arrangement doesn't count as EFS, whatever status Bedrock displays.

**Business Associate Agreement (BAA).** Its effect on EFS depends on who signed it with you. If your company holds a BAA with Anthropic, EFS is not currently available to your organization on Bedrock. If the BAA is with your cloud provider, it doesn't lift the restriction on protected health information.

**`enabled`.** A status that Bedrock can show for EFS. It can appear while EFS is not yet live, so it is not evidence that setup is complete.

**Protected health information (PHI).** Content that rules traffic out of EFS. Do not use EFS for traffic that includes PHI, with or without a BAA from your cloud provider.

**Your own Amazon S3 bucket.** The storage that your organization connects. EFS is live only once that connection exists.

**Zero data retention.** The condition under which Claude Opus 5.6 on Bedrock can go without a bucket. The exemption holds only if AWS confirms that zero data retention is on for that model, so look into how data retention works for Claude Opus 5.6 on Bedrock before setting up EFS for it. Ask AWS before using any other model without a bucket.